**Claude Code headed in the wrong direction halfway through my session. What do I use to get it back on track?**

Claude Code has a rewind menu for this situation. Its purpose is course correction, so it is the feature to use when a session has drifted from what you wanted. The rewind menu belongs to a small set of steering tools for long sessions, which also includes plan mode for scoping the work and directed compaction for keeping important details in summaries. Claude Academy teaches all three in Claude Code in Action, a course of about 1 hour for developers who already use Claude Code for single prompts.